**Hi, junior dev here! My lead wants "something runnable" delivered with my Claude API prompt caching fix. Any idea what that should be?**

A cache probe fits that description. It is a scratch script, written for your project's stack, that sends one representative request twice with byte-identical content, prints `input_tokens`, `cache_creation_input_tokens`, `cache_read_input_tokens` and `output_tokens` for both, and exits non-zero if the second request read nothing from the cache.

Ship it alongside the caching diff. Your lead can run it on the old code, apply your change, run it again and see the difference in usage first-hand. Mention in your notes that each run spends real tokens and may execute the project's tools, so it needs approval, plus a scratch environment if those tools mutate state.